Some default connectors in Anthropic's legal plugin suite turn up in one plugin and nowhere else. For product-legal those are Linear, Atlassian (Jira) and Asana, and for litigation-legal they are Everlaw, Trellis and Aurora. The commercial-legal plugin alone has Ironclad and DocuSign / DocuSign CLM, corporate-legal alone has Box, and legal-builder-hub alone has Lawve AI. The table of connectors shipped in each plugin's default `.mcp.json`, found in the CONNECTORS.md file of Claude for Legal, gives these pairings.